**I figured everything in a Security posture activity's `actor` object nests under OCSF `actor`. Is that so for the IP address and user agent too?**

Those two move elsewhere. In the Compliance API mapping to the Open Cybersecurity Schema Framework (OCSF) 1.6.0, the destination also depends on the actor type. For a `user_actor` only, `actor.user_id` becomes `actor.user.uid`, `actor.email_address` becomes `actor.user.email_addr`, `actor.ip_address` becomes `src_endpoint.ip`, and `actor.user_agent` becomes `http_request.user_agent`. A sample excerpt:

```json
{
  "actor": {
    "user": {
      "uid": "user_01TuVwXyZaBcDeFgH2JkLmN4",
      "email_addr": "admin@example.com"
    }
  },
  "src_endpoint": { "ip": "192.0.2.34" },
  "http_request": { "user_agent": "ExampleBrowser/1.0" }
}
```

A `system_actor` has a rule of its own: `actor.service` maps to `actor.app_name`, and that row applies to no other actor type.